`zoom_events_registrants:read` and `zoom_events_registrants:read:admin` are a pair of Zoom classic OAuth scopes, the named permissions an app requests, in the Zoom Events group. Both are described as "View event registrants information" in the classic scopes reference that ships with the Zoom plugin in Anthropic's knowledge-work-plugins repository, and both are associated with two APIs: List registrants and List session attendees.